`backgroundTasks(toolUseId?)` is a `Query` method in the TypeScript Agent SDK that moves the running Bash commands and subagents the current turn is waiting on to the background. It does what Ctrl+B does in Claude Code's interactive terminal. Given the `toolUseId` of a tool call, it backgrounds only the Bash command or subagent that call started. Without an argument, it backgrounds every foreground task. TypeScript SDK v0.2.139 or later is required.

```typescript
// q is the Query object returned by query()
await q.backgroundTasks(toolUseId); // one task
await q.backgroundTasks();          // all foreground tasks
```